**Handling refusals on Claude Platform: where the fallback happens**

A refused request is one that a model declines to fulfil. Claude Platform supports falling back in that situation, which means sending the request to another model. The fallback can take place in two locations: on the server, or in the SDK. Anthropic's cookbook guide "Classifier fallback and billing for Claude Fable 5" treats both locations, and it begins from the same first step, which is detecting that a request was refused.

An application can also carry out the retry itself. In this client-side pattern, the developer's own code does three things in order. It detects the refusal, it sends the request to a second model, and it keeps the conversation on that second model afterward. The third step is part of the pattern: once the second model has taken the request, later turns of the same conversation go to it as well.

Server-side fallback moves the handoff to the server, and it can be used together with streaming, the mode in which response text arrives piece by piece. A streaming application that uses server-side fallback can display text as it comes in, mark the point at which another model takes over, and find out which model produced the answer.

Choosing among these approaches therefore means deciding who performs the switch between models: the server, the SDK, or the application's own retry code.